**A wrong tunnel ID or domain in MCP tunnel setup**

A Claude Enterprise MCP tunnel install names its tunnel by ID and domain: `tunnel.id` and `tunnel.domain` on Helm, or `TUNNEL_ID` and `TUNNEL_DOMAIN` in `.env` on Docker Compose. The tunnel's page in claude.ai is the reference for finding and fixing an incorrect one. When your settings agree with the page, the bad value is one that setup stored, and it needs correcting. This check answers the setup error `Each tunnel has its own domain`.